**Three attach conditions unrelated to bucket activation**

An activated Google Cloud Storage bucket can still be turned away by a Claude Admin API attach under Enterprise Frontier Safeguards (EFS, beta). A bucket and workspace must share a user profile or both have none; otherwise the code is `storage_profile_mismatch`, and the `message` says what to do. An organization with a Business Associate Agreement must enable EFS in the Claude Console and tick the protected health information checkbox, as `baa_confirmation_required` signals. A refusing organization policy, such as one requiring Anthropic Human Review, has to be changed first, and it produces `workspace_policy_violation`.